**If risk detection reports nothing, are my agents clean?**

*I'd love to treat a quiet report from our self-hosted Claude Managed Agents server as proof that nothing went wrong. Fair?*

A quiet report isn't proof. Risk detection reviews are calls to Claude Haiku 5.5, and the reviewer can be wrong in both directions: it can miss risky behavior, and it can flag a session by mistake. Coverage has a gap as well, because checks skip very large sessions. There's also an availability limit, since some self-hosted servers can't run risk detection at all, so confirm that yours can. When a session is flagged, use the evidence in the finding to judge whether the flag is correct.